**My manager wants a short justification before we move our Agent Skills into Git. What do we actually gain?**

Three things, and they fit on one slide. First comes history tracking: Git records how each Skill changed over time. Second is code review, since changes go through pull requests where a colleague can read them before they merge. Third is rollback capability, meaning that you can return to earlier Skill content when a change turns out badly.

The move is also a natural fit. An Agent Skill for Claude is a directory made of `SKILL.md` plus any bundled files, so each one maps to a Git-tracked folder.